**Claude in Chrome (Beta)**

Claude in Chrome is a feature that Anthropic added to Claude Code in version 2.0.72, where it was labeled Beta. It works with the Chrome extension, found at https://claude.ai/chrome, and lets users control their browser directly from Claude Code. Claude Code itself is an agentic coding tool that lives in the terminal and takes natural language commands.